**Q: Planning next quarter's work. Our desktop agent runs Claude Opus 4.8 with the `computer_20251124` computer use tool. What actually forces a move to the new toolset?**

A model change forces it. `computer_20251124` and `computer_20250124`, the two earlier beta versions of Claude's computer use tool, keep working with no code changes on the models listed for each version, and Claude Opus 4.8 is listed for `computer_20251124`.

Schedule the upgrade ahead of any switch to a model that accepts `computer_toolset_20260801` but not your version. Claude Opus 5.6 is one such model. The upgrade path is the same from either earlier version: ten changes covering the beta header, the `tools` entry, zoom, dispatch, batches, results, key repeats, image resizing, unsupported options and the streaming header. Make them together, not one at a time.